When a coding bootcamp's assignment deadline passes, its feedback generator sends a burst of submissions to the Claude API and gets told to slow down. The developer's fix is a hard-coded five-second pause, which is only a guess at the right wait.

The server's reply can state the wait itself. In the Anthropic Python SDK, an `anthropic.RateLimitError` carries the HTTP response as `e.response`, and that response's `retry-after` header gives the number of seconds to hold off. The header may be missing, so the lookup below falls back to `"60"`, meaning 60 seconds, and converts the string with `int()`.

```python
import time
import anthropic

client = anthropic.Anthropic()
try:
    response = client.messages.create(
        model="claude-opus-5-6",
        max_tokens=1024,
        messages=[{"role": "user", "content": "Give feedback on: print('hi')"}],
    )
except anthropic.RateLimitError as e:
    retry_after = int(e.response.headers.get("retry-after", "60"))
    time.sleep(retry_after)
```